Renée works from her laptop on a remote build server through the desktop app. Her organization has the HIPAA configuration applied on Claude Enterprise. After an automatic cleanup, her old local sessions are gone, but the remote ones still appear in her list with project names visible.

Those are SSH sessions in the Code tab of Claude Desktop. When Claude Desktop deletes inactive local sessions, it leaves SSH sessions in the session list, along with their titles, folder paths, and branch names. They stay until Renée deletes them herself.

Deleting them may still not clear everything. Unsent messages and copies of the conversations can remain on her computer afterward. To find what is left, she or her administrator checks two places: the Claude Desktop data folder (`~/Library/Application Support/Claude` on macOS) and the folders in `~/.claude/projects/` whose names start with `ssh-`.